The data an integration wants from the Claude Compliance API decides its key type. For the Activity Feed alone, an Admin API key from the Claude Console's Admin keys page (prefix `sk-ant-admin01-`) belongs on `GET /v1/compliance/activities`. For chats, messages, projects and other user data, that key falls short, since `read:compliance_user_data` cannot be placed on it. Go to claude.ai, select the scope, and create a Compliance Access Key, whose prefix is `sk-ant-api01-`.